`group_by[]=api_key_id` on the cost endpoint of the Usage and Cost Analytics API (beta) reports cost for each API key. Together with the filter `products[]=claude_code`, it gives Claude Code cost by key. It takes the place of `group_by[]=actor`, the grouping that gives Claude Code cost per user.

```text
products[]=claude_code&group_by[]=api_key_id
```